Support staff for a ski resort's guest messaging tool want each bug report to include the HTTP details of the Claude call involved. The .NET developer building the report form needs to know where each detail lives.

In the Anthropic C# SDK, prefixing a call with `WithRawResponse` returns an object carrying the HTTP side of the Claude API's answer. Three properties matter here:

- `StatusCode` gives the HTTP status.
- `Headers` gives the response headers.
- `RawMessage` gives the raw `HttpResponseMessage`.

```csharp
using Anthropic;
using Anthropic.Models.Messages;

AnthropicClient client = new();

MessageCreateParams parameters = new()
{
    MaxTokens = 1024,
    Messages = [new UserMessageParam { Content = "Draft a welcome note for arriving guests." }],
    Model = Model.ClaudeOpus5_6,
};

var response = await client.WithRawResponse.Messages.Create(parameters);
var statusCode = response.StatusCode;
var headers = response.Headers;
var rawMessage = response.RawMessage;
```

The form can fill its status and header fields from the first two properties. Any existing code that expects an `HttpResponseMessage` receives the third.